**One approval, many packages**

A user says yes once to a single eval command, and from then on any code that command runs during the session does so in the user's name without another prompt. In `/claude-api hillclimb`, where rounds on a Claude-powered app can run unattended, unpinned dependencies could therefore bring different code under that same permission. The allowlist entry is the loop's security boundary, so it stays limited to the runner command, and the runner's dependencies are held in place with a lockfile and `npm ci`.